**Can Sonnet advise Opus in Claude Code?**

The answer depends on the version. Sonnet 5.5 or later can guide an Opus 4.7 or Opus 4.8 main model (Sonnet 5.5 itself from Claude Code v2.1.287), as can Fable and Opus 4.7 or later. An Opus 5 or later main model takes no Sonnet, only Fable or Opus 5 or later. In reverse, Sonnet 5.5 and Sonnet 5.6 main models accept Fable or Opus 5 or later, plus Sonnet 5.5 or later for the first and Sonnet 5.6 for the second. Fable needs Fable access. These are pairing rules of the deprecated advisor tool.